**Keeping the browser sign-in response on the machine**

During browser sign-in, the response from Microsoft Entra never leaves the user's machine, because Entra redirects to a listener running on that same device. The address that makes this happen is `http://localhost`, entered as a custom redirect URI with none of the suggested URIs checked. It belongs on the **Mobile and desktop applications** card (Windows, UWP, and Console) and not on the iOS / macOS card. Admins add it under **Authentication** in the Entra app that they register for the local Microsoft 365 connector in Claude Desktop on 3P.